A tailor shop's developer copied a starter proxy config and is puzzled by an entry named `echo` that points at a host she never created. In MCP tunnels on Claude Platform (research preview), `echo: http://hello-mcp:9000` under `routes` targets the sample MCP server, meant for testing when no real one is available.

The sample is a Python file saved as `mcp-tunnel/hello_server.py`:

```python
from mcp.server import MCPServer

mcp = MCPServer("hello-server")


@mcp.tool()
def hello(name: str = "world") -> str:
    """Say hello to someone."""
    return f"Hello, {name}!"


if __name__ == "__main__":
    mcp.run(transport="streamable-http", host="0.0.0.0", port=9000, stateless_http=True)
```

It joins the stack as a service appended under `services` in `docker-compose.yaml`:

```yaml
  hello-mcp:
    image: python:3.13-slim
    working_dir: /app
    volumes:
      - ./hello_server.py:/app/hello_server.py:ro
    command: sh -c "pip install --quiet mcp && python hello_server.py"
    restart: unless-stopped
```

For her fittings MCP server, she can replace the `echo` route in `config/mcp-proxy.yaml` or add a new route beside it.